# Decision Guide: Choices During a Claude for Government Pilot of Claude Desktop

Configuring one machine by hand lets an administrator confirm that Claude Desktop works with Claude for Government before a wider rollout.

**Which account runs the installer?** On Windows, use a local administrator, because the installer registers a Windows system service.

**The claude.ai sign-in screen appeared. Sign in or wait?** Wait. An app that has not been configured shows this screen, and setup continues from it without signing in.

**Is Configure Third-Party Inference the right menu item?** Yes, despite its name. It is in the **Developer** menu, which appears after developer mode is enabled, and it opens the configuration window.

**Source looks dimmed. Can it be used?** It can. On an unconfigured machine it comes last in the left sidebar and still responds to a click. Enter the full bootstrap address, `https://<claude-for-government-host>/gateway-api/user/bootstrap`, in its **Bootstrap config URL** field.

**Should the provider, credentials, or models be filled in?** No. Claude for Government delivers all three after sign-in, so the other fields stay as they are.

**Allow the Gateway base URL or not?** This is the model inference address shown after sign-in. Allow it if it is on the agency's Claude for Government host. Otherwise leave **Allow** unclicked, open the configuration window again from **Developer**, correct **Bootstrap config URL** in **Source**, and click **Apply Changes** followed by **Save & Restart**.

**How does the pilot become a fleet profile?** The window's **Export** menu generates files for a device management system. First verify that **Trust bootstrap-delivered settings** under **Source** is off, so the files do not carry it. Before deploying, confirm that the profile sets `bootstrapUrl`, `disableDeploymentModeChooser` (`true`), and `deploymentMode` (`3p`, required on Claude Desktop 4.16336.0 or later).